**Will excluding web search blocks lower my token usage?**

*I set `"response_inclusion": "excluded"` on `web_search_20260318` expecting fewer tokens from the Claude API. The usage numbers didn't improve. What am I missing?*

The setting doesn't affect token usage. The `response_inclusion` parameter, available on `web_search_20260318` and later, decides whether certain blocks appear in the API response. With `"excluded"`, the API drops nested `server_tool_use` and search result pairs that a completed code execution call in the same response consumed. Claude reads the output of that code rather than those blocks, so removing them leaves the token count the same. The token reduction on search-heavy requests comes from dynamic filtering itself, where code filters results so that only relevant content reaches the context window.